Nayid Orozco of Prosper Global, the humanitarian organization, said the biggest surprise in how staff responded to Claude was how often people stopped describing it as a productivity tool and started calling it a thought partner. One advisor described Claude as a genuine thought partner rather than just a formatter after it worked through a full indicator framework, the set of metrics for measuring outcomes, covering an impact statement, four outcomes, and fourteen outputs.